**Longtime Claude Code user here. Esc interrupts Claude, and Ctrl+C clears my prompt or starts the exit sequence. If I use them to cancel voice dictation, do I trigger those too?**

You don't. The keypress that cancels a voice dictation in the Claude Code CLI is used for the cancel alone.

If Claude is responding and you press `Esc` to abandon a recording, the response is not interrupted. If you press `Ctrl+C` instead, that press does not clear the prompt, and it isn't counted as the first of the two presses that exit Claude Code.

What the press does do is stop the microphone, discard the transcript, and restore the prompt's earlier contents. Canceling this way applies when no panel, question, or permission prompt is open.